**Merge queue entries that wait for a missing check**

Entries in a GitHub merge queue can sit waiting when the **Claude Approvals** check is required but never appears on the queue's commits. Claude Approvals normally marks those commits as passed, with the title **Stamped for merge queue**, and a missing app permission prevents it from posting any check there. The person who can fix this is an owner of the GitHub organization, who accepts the Claude GitHub App's **Merge queues** permission.